Yuki designs interfaces for a ticketing service and wishes her prototypes reached customers, not just slide decks. StackBlitz's stated aim for Bolt, its app builder powered by the Claude Agent SDK, matches hers. Founding Engineer Dominic Elm said: "The idea is that Bolt can generate a prototype that is not just a throwaway. You can take it and hand it to an engineer and they can ship that code almost as-is to production and just connect the business logic to the components." The engineer's remaining job, in that picture, is the business logic. Elm also described the wider ambition: "The goal is to get PMs and designers actually integrated into the development lifecycle and able to contribute to production code."